`session_rate_limited_error`, `agent_archived_error` and `environment_archived_error` are example values of `error.type` in Claude Managed Agents (beta). The field appears on a failed deployment run, which records a scheduled deployment's unsuccessful attempt to start a session, and it states why session creation was rejected. These three are examples, not a complete list. A failure caused by an archived environment looks like this excerpt:

```json
"session_id": null,
"error": {
  "type": "environment_archived_error",
  "message": "environment `env_01abc` is archived"
}
```